**Priority capacity or standard capacity for a request**

Anthropic offers different levels of service for API requests, and a call to Claude's beta Messages API can run on standard capacity or, where it is available, on priority capacity. The choice is made per request in the body, using either `"standard_only"` or `"auto"` as the value. The optional parameter that takes those strings is `service_tier`.

```json
"service_tier": "standard_only"
```